**What exact JSON shape does a Safety Case response take for EFS on Amazon Bedrock? I'm generating these files from our review tool.**

Six fields, and no others:

```json
{
  "schema_version": 1,
  "case_id": "<id from the Case file>",
  "submitted_at": "2026-12-17T19:12:40Z",
  "determination": "no_violation",
  "policy_categories": [],
  "verdicts": []
}
```

A Safety Case is the file that Enterprise Frontier Safeguards (EFS) places under `review-cases/` when automated review finds possible misuse, and `case_id` is copied from it. The example above reports no violation. Since a tool is writing the file, check that it doesn't serialize its own metadata into the object: a response containing any field beyond `schema_version`, `case_id`, `submitted_at`, `determination`, `policy_categories` and `verdicts` is dropped. Save the result as `review-responses/CASE_ID.json`.